Copying the data is one of the two ways to move a user of Claude Desktop on third-party (3P) to a new device, the other being an export and import. An administrator performs it by copying the user's application-data directory and related folders to the same paths on the new device. The method is available on devices that get their configuration from MDM, either directly or through a bootstrap server, or from the Enterprise Admin Console.